**Q: I assumed that if I want a say in what Claude looks up, I have to run the searches myself and paste in the results. Is that right?**

No, Claude's web search covers that case. It is helpful when you want to steer Claude more closely: you tell Claude generally what to search for, and Claude handles the process of running the web searches and analyzing the results.

You might say, for instance, that you want recent news headlines about a specific company. You have set the direction, and Claude does the searching and reads through what comes back. You keep control over the topic without doing the searching or the pasting yourself.